**Default parallelism and timeout for GEO FASTQ downloads**

Four parallel downloads and a 600-second timeout are the defaults when the nextflow-development skill in Anthropic's bio-research plugin fetches FASTQ sequencing files for a GEO study. The flags `-p/--parallel` and `-t/--timeout` change them. To limit what gets fetched, a user can filter by data type with `-s/--subset` (such as "RNA-Seq:PAIRED") or pick a sample group interactively with `-i/--interactive`. The one required option is the destination directory, `-o/--output`. All five belong to the `download` command of `sra_geo_fetch.py`.

```bash
python scripts/sra_geo_fetch.py download GSE110004 \
    --subset "RNA-Seq:PAIRED" \
    -o ./fastq \
    --parallel 4
```